The membership coordinator of a chain of climbing gyms has two jobs before Friday. He needs to look at how his group of lapsed members is defined and how the automated messages to them are set up, and he has to write a first version of the win-back email.

Both jobs fall within what the Customer.io plugin for Claude covers. According to its Claude marketplace listing, the plugin lets users build and analyze automations, segments and profiles in Journeys, and draft emails in Design Studio. Journeys and Design Studio are both parts of Customer.io.

For the coordinator, the lapsed-member group is a segment and the automated messaging is an automation, so each can be analyzed or built in Journeys. The win-back message is a Design Studio email, and the listing's verb for those is "draft." The plugin connects Claude to Customer.io with the official MCP connector.